An administrator at a logistics company tells a developer that the claude.ai projects are labeled with "Cost code". The developer, writing a spend export, needs to know how that name should appear in a request.

The Usage and Cost Analytics API's reports by project tag, in beta for Claude Enterprise organizations, identify a project label by its tag key. The key is derived from the tag's name on the tags page under **Organization settings** in claude.ai (`https://claude.ai/admin-settings/tags`). Write the name in lowercase and put an underscore in place of each space, so **Cost code** becomes `cost_code`.

That key goes between the square brackets of the group-by value, as in this Python SDK call:

```python
client = anthropic.Anthropic()

rows = client.beta.organization.analytics.cost.list(
    starting_at="2026-11-01T00:00:00Z",
    ending_at="2026-12-01T00:00:00Z",
    group_by=["claude_project_id", "tags.claude_project[cost_code]"],
    limit=1000,
)
```

The `claude_project` part stays as written whatever the tag is called.